**I went through every check and my MCP connector still won't sign in on claude.ai. Where do I report it, and what should I send?**

File it on GitHub, in the `anthropics/claude-ai-mcp` issue tracker at https://github.com/anthropics/claude-ai-mcp/issues. That tracker is the place to report a Claude MCP connector failure once the diagnostic checklist hasn't revealed the cause.

For a connection or sign-in failure like yours, put three things in the issue: the reference ID starting with `ofid_`, which shows in the claude.ai error message and page URL; your server URL; and what your server-side logs recorded during the attempt. Report soon after the failure, because the ID is time-limited. A tool-call failure has no such ID and needs the tool name, the UTC time and the connector URL instead.